**Making Claude copy the style and not the details**

You want Claude to pick up how your sample replies are shaped and how they sound, without also repeating a habit such as a brewing tip at the end. Since any trait common to all the samples can carry over into Claude's output, the common traits should be only the ones you want. On Claude Platform, the guideline for selecting prompt examples follows from this: hold format and tone steady across the set, and let everything else differ.